**`name` in Update User Profile**

`name` is an optional body parameter of the Claude API's beta Update User Profile endpoint, `POST /v1/user_profiles/{user_profile_id}`, which edits the record of an entity that a platform serves. Its type is string or null, and a string must have a minimum length of 1 and a maximum length of 255 characters. When present, it replaces the name stored on the profile. When omitted, the stored name remains unchanged.

```json
{
  "name": "Example User"
}
```